**Checking a Server Card's CORS from two places**

Diagnosing a CORS problem and confirming one need different vantage points. A backend request sees all the response headers and can name precisely which is absent, but enforcement of CORS happens only in a browser. For that reason the MCP Inspector web client (2.21.0 and later) tests a Server Card, a remote MCP server's JSON description, twice: from its backend and from the page itself. The result to treat as ground truth is the browser's, reported in the hosting checks under **CORS (this browser)**.